"Are you in the launch plan right now? I don't want to redo something you're already fixing." Omar, a product manager, sends messages like this several times a day because he can't tell who is working on a document or what they have touched.

A shared doc artifact in Claude shows this directly. A doc artifact is a document Claude creates from a chat, which can then be shared with teammates from the same organization. Anyone added to it can see who else is active, and can see the comments and changes that others make.

Omar asks Claude to put the launch plan into a doc and adds his engineers and designer. Each of them gets that visibility once added. What Omar can make and share depends on his Claude plan.